**Finishing a vlog, tutorial or course lesson**

A course lesson, tutorial, or vlog recorded as raw talking-head footage can be edited into a finished video from Claude. The pacing is tightened, filler words and retakes are cut, and the video gains layouts, supplementary footage known as b-roll, and lower-thirds, which are graphics near the bottom of the frame. The component responsible is `edit-talking-head-video`, included in the Descript plugin in the Claude marketplace.